`UserPromptExpansion` hooks in Claude Code take a `matcher` that names one of your skills or commands. `PreSkillShellCommand`, which runs before a shell command in a loading skill, matches the tool that runs the command, `Bash` or `PowerShell`. `Elicitation` and `ElicitationResult` both match the name of an MCP server you have configured.

```json
{
  "hooks": {
    "PreSkillShellCommand": [
      {
        "matcher": "PowerShell",
        "hooks": [
          { "type": "command", "command": "/path/to/check.sh" }
        ]
      }
    ]
  }
}
```